**Comparing Three Operations Skills by Their Trigger Phrases**

In the Claude plugin marketplace, three skills in the Operations plugin are described with trigger phrases, meaning words or short expressions that the listing says to trigger the skill with. The three are compliance-tracking, process-optimization, and risk-assessment.

| Skill | Function | Trigger phrases include |
|---|---|---|
| compliance-tracking | Tracks compliance requirements and audit readiness | "compliance", "audit prep", "SOC 2", "ISO 27001", "GDPR", "regulatory requirement" |
| process-optimization | Analyzes and improves business processes | "this process is slow", "how can we improve", "streamline this workflow", "too many steps", "bottleneck" |
| risk-assessment | Identifies, assesses, and mitigates operational risks | "what are the risks", "risk assessment", "risk register", "what could go wrong" |

The vocabulary differs from row to row. For compliance-tracking, every phrase is a noun or a proper name: three general terms sit beside the three specific names "SOC 2", "ISO 27001", and "GDPR".

Phrases for process-optimization sound more like everyday complaints and requests. "This process is slow" and "too many steps" state a problem, "bottleneck" names one, and "how can we improve" and "streamline this workflow" ask for a remedy.

The risk-assessment phrases split evenly between two styles. "What are the risks" and "what could go wrong" are open questions, while "risk assessment" and "risk register" are terms for pieces of work.

The functions differ as well. Requirements and readiness for an audit are what compliance-tracking follows, a business process is what process-optimization examines and improves, and operational risks are what risk-assessment finds, assesses, and mitigates.